The Claude Code GitLab CI/CD integration, currently in beta, is maintained by GitLab. It runs Claude Code in GitLab pipeline jobs and returns the results through merge requests. Support for it goes through a GitLab issue, number 573776 in the gitlab-org/gitlab project, which is found at https://gitlab.com/gitlab-org/gitlab/-/issues/573776.